**Claude API output cut off mid-sentence**

*Response truncated. `stop_reason` says `max_tokens`. Other calls give `end_turn` or `stop_sequence`. What's the difference, and what's the fix?*

The `stop_reason` field on a Claude API Messages response says why generation ended, and these three values describe different endings. With `end_turn`, Claude finished its response naturally. With `stop_sequence`, generation ran into a custom stop sequence. With `max_tokens`, the output reached the `max_tokens` limit set on the request, which is why your text breaks off. To fix that case, raise `max_tokens` or use streaming. A check in the TypeScript SDK, where `response` is the result of `client.messages.create`, looks like this:

```typescript
if (response.stop_reason === "max_tokens") {
  console.log("Hit the limit: increase max_tokens or use streaming");
}
```